Three installs serve a university's course-catalog assistant through a Claude Enterprise MCP tunnel, using a server certificate that the university supplied. The administrator has a fresh certificate authority (CA) ready and plans to push newly signed certificates tonight, then tell the organization's Owner about it in the morning.

The two actions belong the other way round. When replacing the CA of a supplied server certificate, the administrator first works with an Owner (Owner or Primary Owner) to add the new CA to the tunnel. No certificate from that CA is deployed until it has been added.

Next comes renewing the server certificate from the new CA on every install, so all three here. Each renewed certificate is checked against the new `ca.crt`, the certificate file of the CA just created. The old CA stays unrevoked until a tool-call test of the tunnel passes.